**I'm not very comfortable on the command line. Is it true that Desktop Commander is meant to help people like me?**

Yes, that is what its Claude marketplace listing claims. Desktop Commander is an extension that gives Claude access to local files and the terminal, and the listing says it "bridges technical skill gaps by providing full command-line superpowers through an interface that understands your intent and handles complexity automatically." Put plainly, the pitch is that you state what you want in natural language, and the interface works out your intent and takes care of the complicated parts while still giving you the full power of the command line. That description is the listing's own claim about the extension.